Meeting an unfamiliar table or file raises early questions: how often columns are null, how their values are distributed, whether duplicates or suspicious values are present, and which dimensions and metrics deserve analysis. These are the situations that one skill in Anthropic's data plugin is written to handle. That skill is explore-data, found at `data/skills/explore-data/SKILL.md` in the GitHub repository anthropics/knowledge-work-plugins, and it profiles a dataset to reveal its shape, quality and patterns.